A platform engineer at a logistics firm keeps her team's infrastructure in Terraform. Colleagues talk to Claude in several Slack channels, and she wants her configuration to see how one of those channels is set up without opening an admin screen.

The `anthropic_beta_claude_tag_slack_channel` data source in the Anthropic Terraform provider does this. It reads one Slack channel that has been set up for Claude Tag. By default it returns the settings that the channel stores itself. With `include_inherited` turned on, it returns the settings that apply in the channel instead.

```hcl
data "anthropic_beta_claude_tag_slack_channel" "dispatch" {
  id = var.channel_id
}
```

The provider is installed by `terraform init` from `source = "anthropics/anthropic"`, its only official source address. It is public beta, pre-release software, so Anthropic warns that breaking changes may require updates to her configuration.